# The verification token in a Zoom Team Chat bot

A Zoom Team Chat bot receives events from Zoom at a webhook, the address registered as its Bot Endpoint URL. In the chatbot setup example of the Zoom plugin's team-chat skill, which is partner-built and kept in Anthropic's knowledge-work-plugins repository, one secret serves two purposes at that webhook. The secret is the environment variable `ZOOM_VERIFICATION_TOKEN`.

Its first use is URL validation. When the bot's endpoint settings are saved in Zoom Marketplace, Zoom sends the endpoint an `endpoint.url_validation` request, and success is shown with a green checkmark. The example answers the request with this function:

```javascript
function handleUrlValidation(req, res) {
  const { plainToken } = req.body.payload;

  const encryptedToken = crypto
    .createHmac('sha256', process.env.ZOOM_VERIFICATION_TOKEN)
    .update(plainToken)
    .digest('hex');

  return res.status(200).json({
    plainToken,
    encryptedToken
  });
}
```

The response carries two fields. If validation fails, the example's advice is to ensure that the endpoint returns both `plainToken` and `encryptedToken`.

Its second use is signature checking. The sample server computes an HMAC-SHA256 hash with the token and compares it with the `x-zm-signature` header of each incoming request. For an "Invalid signature" error, the remedy given is to verify that `ZOOM_VERIFICATION_TOKEN` matches the value in Zoom Marketplace.

The token also appears in the example's production `.env` file, where its placeholder is `your_production_token`. That file holds seven variables: `ZOOM_CLIENT_ID`, `ZOOM_CLIENT_SECRET`, `ZOOM_BOT_JID` (set to the production Bot JID, the bot's identifier), `ZOOM_VERIFICATION_TOKEN`, `ZOOM_ACCOUNT_ID`, `PORT=4000` and `NODE_ENV=production`.